**First-time tracing in a TypeScript chatbot backend**

A chatbot backend written in TypeScript sends messages through the Anthropic SDK and has never used the OpenTelemetry SDK. Its developer wants spans printed to the console as a first check. Besides the latest Anthropic SDK, the project needs four packages from the `@opentelemetry` scope:

```bash
npm install @opentelemetry/api @opentelemetry/sdk-trace @opentelemetry/context-async-hooks @opentelemetry/core
```

Within that scope, the names are `api`, `sdk-trace`, `context-async-hooks` and `core`.